The Era Context plugin for Claude, which manages personal finances, lists 24 tools on its Claude marketplace page. Each tool name begins with a prefix followed by two underscores, and the prefixes sort the tools into six groups: accounts, billing, connections, insights, knowledge and transactions. For example, `insights__get_cash_flow` belongs to the insights group and `knowledge__remember` belongs to the knowledge group.